Whether a Google Cloud deployment of Claude is Anthropic managed or Google managed makes no difference to the status of schema-following JSON responses: Claude Models on Google Cloud offers them as stable in both forms. Developers calling the Claude API directly, or working through Microsoft Foundry, also get them as a stable feature. These responses, shaped by a JSON schema sent in the request, are called structured outputs.